Two checks matter before running Claude Agent Skills (packaged instructions and resources) on one particular cloud platform. Is the deployment a Hosted on Anthropic deployment? No other kind is covered. Does the application call `GET /v1/skills/{skill_id}/versions/{version}/content` to download a skill version? That endpoint is unsupported there. Within those two limits, Skills are listed as available through the Messages API for all models. The platform with these conditions is Microsoft Foundry.